# Worked Example: Following One Call to `example_search_users`

The complete example server in the mcp-builder Python guide (`skills/mcp-builder/reference/python_mcp_server.md` in Anthropic's anthropics/skills repository) defines one tool for a placeholder "Example" service. It uses FastMCP, the high-level server framework of the Model Context Protocol (MCP) Python SDK. Suppose the tool is called with the query `john`.

**Registration.** The call reaches an `async def` that takes a single validated Pydantic argument and returns a string:

```python
@mcp.tool(
    name="example_search_users",
    annotations={
        "title": "Search Example Users",
        "readOnlyHint": True,
        "destructiveHint": False,
        "idempotentHint": True,
        "openWorldHint": True
    }
)
async def example_search_users(params: UserSearchInput) -> str:
```

**The request.** Inside a `try` block, the tool calls the shared helper `_make_api_request(endpoint, method="GET", **kwargs)` with the endpoint `"users/search"`. The helper opens an `httpx.AsyncClient`, calls `client.request` on `f"{API_BASE_URL}/{endpoint}"` with `timeout=30.0`, runs `response.raise_for_status()` and returns `response.json()`.

**No matches.** An empty user list ends the call with `No users found matching 'john'`.

**Matches.** Otherwise `params.response_format` picks the shape. Markdown output starts with a heading, adds a line of the form "Found {total} users (showing {n})" and gives each user a `## name (id)` section. JSON output is `json.dumps` with `indent=2` over `total`, `count`, `offset` and `users`.

**A failure.** If the API answers with status 429, the exception is caught by `except Exception as e` and the tool returns `_handle_api_error(e)`, which here is "Error: Rate limit exceeded. Please wait before making more requests." The same helper has dedicated messages for 404 (resource not found), 403 (permission denied) and `httpx.TimeoutException`. Any other `httpx.HTTPStatusError` gets a generic message containing the status code, and any other exception is reported by its type name. The failure comes back as an ordinary return string.